**Q: I was going to treat `last_sync_ended_at` as the time of the last successful sync. Is that safe?**

It is not. In items of the Anthropic Terraform provider's `anthropic_beta_plugin_marketplaces` data source, `last_sync_ended_at` is an RFC 3339 timestamp for when the most recent synchronization attempt to finish did so, whatever its outcome. A failed attempt counts as well. The outcome of the most recent synchronization is in `sync_status`.

A timestamp also does not prove that any synchronization happened. For a repository plugin marketplace on which none has run yet, the attribute holds the time the marketplace was created. It is null for a plugin marketplace that is not synchronized from a repository.